# Code review: a legal summarizer on the Claude Messages API (Python)

The function under review adapts the Claude Cookbook guide "Summarization with Claude" (August 2024). `client` is the API client, and `get_text` is the helper that returns the reply text.

```python
def guided_legal_summary(text, max_tokens=8192):
    prompt = f"""Summarize the following legal document. Focus on these key aspects:
1. Parties involved
2. Main subject matter
3. Key terms and conditions
4. Important dates or deadlines
5. Any unusual or notable clauses
Provide the summary in bullet points under each category. Wrap your entire summary in <summary></summary> tags.
Document text:
{text}
"""
    response = client.messages.create(
        model="claude-sonnet-5-5",
        max_tokens=max_tokens,
        system="You are a legal analyst known for highly accurate and detailed summaries of legal documents.",
        messages=[{"role": "user", "content": prompt}],
    )
    return get_text(response)
```

**Prompt: approved.** It names the guide's five aspects (parties, subject matter, key terms and conditions, dates or deadlines, unusual or notable clauses) and asks for bullets under each category inside `<summary>` tags. The model, system prompt and 8192 default for `max_tokens` also match.

**Missing stop sequence.** The prompt requests the tags, but the call omits the argument that goes with them. Add the line below, which ends generation at the closing tag and leaves that tag out of the reply.

```python
stop_sequences=["</summary>"],
```

**Raw return value.** Callers would receive the opening tag and anything ahead of it. Drop that part before returning:

```python
return get_text(response).split("<summary>", 1)[-1].strip()
```

**Hard-coded model (suggestion).** The guide's later sublease function accepts the model as an argument, so that a different Claude model can be picked for each summarization task. Follow its signature and pass `model=model` in the request:

```python
def guided_sublease_summary(text, model="claude-sonnet-5-5", max_tokens=8192):
```